**The 200-wallet threshold in Tres onboarding**

Above 200 wallets, a batch being uploaded to Tres Finance is not checked through the API for wallets that already exist there. Claude leaves that check out and displays an informational note in its place. The condition is a batch larger than 200, and it is set by tres-wallets-upload, a skill in the TRES Finance plugin for Claude Code.